**Does every call need the whole rulebook?**

That question decides how to treat a big reference text that is pasted into all of an application's Claude API prompts. If a typical call draws on just one section, the rest is paid for without being used, and the lever is to place the text behind a tool or skill. If calls need most of it, the text should stay in the prompt. The eval is the second check: when it starts missing cases that depend on rules the model must seek out, the move should be skipped.